**Q: Shell script spawned by `ant beta:worker poll --on-work`. How do I get the session's secret into the sandbox it launches?**

Parse it from stdin. For self-hosted Claude Managed Agents environments, `ant beta:worker poll --on-work` does not set `ANTHROPIC_WORK_SECRET` for the script it spawns. The script receives the work item as JSON on standard input, and the credential is in the `secret` field:

```bash
ANTHROPIC_WORK_SECRET=$(jq -r '.secret // empty')
export ANTHROPIC_WORK_SECRET
# launch this session's container, passing the variable in
```

The `// empty` part makes `jq` print nothing when the field is missing or null. This value is the per-session credential that the worker in the container uses, memory stores included. Pass it only into the sandbox for that one session, and keep both the variable and the raw JSON out of your logs.